An in-house counsel hears that a new community skill was published yesterday, yet it does not appear when he searches. A stored index is a possible explanation. The registry-browser skill of the Legal Builder Hub plugin, in Anthropic's claude-for-legal repository, keeps a local copy of the registry index so that browsing is fast. That copy, the cache, lives here:

```
references/registry-cache.json
```

The skill refreshes the cache under two conditions: when it is more than 7 days old, or on request. A cache built three days ago is still within that window, so it would not include yesterday's addition. He does not need to wait for the 7 days to pass, because he can ask for a refresh and search again.